**Can I send safeguards data to our own storage and still keep Anthropic's human review on for a new workspace?**

No. Anthropic doesn't offer human review of data held in a customer's own storage. In the Claude API's beta Create Workspace endpoint (`POST /v1/organizations/workspaces`), `inference_data_privacy.safeguards_storage` controls where the data retained by Anthropic's safeguards systems goes. If the new Workspace would have it set to External Storage while `inference_data_privacy.human_review` is enabled, the call returns HTTP 400 with `human_review_on_with_external_storage`.

There are two fixes. Set `human_review` to `disabled`, which requires Anthropic's approval for your organization, or set `safeguards_storage` to `internal`. Either way, `inference_data_privacy` needs `efs-2026-10-01` in the `anthropic-beta` header.